**`BetaComputerZoomConfig` and related override objects**

`BetaComputerZoomConfig` holds the config overrides for the `zoom` tool in the computer toolset of the Claude API beta Messages reference. It is one of several per-tool override objects. `BetaComputerTripleClickConfig` serves `triple_click`, `BetaComputerTypeConfig` serves `type`, and `BetaComputerWaitConfig` serves `wait`. Each is described as its own tool's config overrides.

```
BetaComputerTripleClickConfig   triple_click
BetaComputerTypeConfig          type
BetaComputerWaitConfig          wait
BetaComputerZoomConfig          zoom
```